The `email` and `role` arguments of `client.organization.invites.create` tell the Claude Admin API whom to invite and which organization role to offer, for example `developer`. The Python SDK returns an invite object that includes `status` and `expires_at`. Inviting a member counts as a sensitive action in a Claude Console organization, so by default it accepts only an access token with the `org:admin` scope and not an Admin API key.

```python
client = anthropic.Anthropic()

invite = client.organization.invites.create(email="user@example.com", role="developer")

print(f"status: {invite.status}")
print(f"expires_at: {invite.expires_at}")
```